**Where a playground entry states its weak points**

Anything that a reader should not rely on has a designated place in the README of a claude-code-playground entry, an entry being one Claude Code setup, skill or demo shared as-is by Anthropic DevRel. The same place holds the rough edges the author knows about, the hard-coded parts, and the choices the author would now make differently. In `_template/README.md`, the repository's entry template, its heading is "Notes / limitations".